**Can `budget_tokens` equal my output limit? I have both at 1,024 for Claude Sonnet 4.6 over the OpenAI SDK.**

No. In Claude's OpenAI SDK compatibility layer, a `thinking` object of type `enabled` needs a `budget_tokens` value of at least 1,024, and that value must be less than `max_tokens` or `max_completion_tokens`, whichever one you set. Your budget meets the minimum, so raise the output limit. In Python:

```python
response = client.chat.completions.create(
    model="claude-sonnet-4-6",
    messages=[{"role": "user", "content": "Who are you?"}],
    max_tokens=4096,
    extra_body={"thinking": {"type": "enabled", "budget_tokens": 1024}},
)
```

One exception affects what the number does. Some models reject `enabled` in the native Claude API, and for those the layer converts `enabled` to adaptive thinking. You still have to send `budget_tokens` there, but it has no effect.